**I'm new to contributing to MCP. Who looks after things like mailing lists, calendars and the Discord notifications? I assumed an infrastructure team only dealt with servers.**

The Model Context Protocol (MCP) Infrastructure Working Group covers more than servers, and meetings and communication is one of the areas in its scope. That area includes Google Workspace accounts, aliases, mailing lists, calendars, scheduling, agendas and notifications. Discord integrations and MCP bridges for important project events belong to it as well. The group's role here is the tooling. Moderation policy and communications policy are out of its scope, so it doesn't set the rules for how those channels are used.